"Deploying agentic AI across the enterprise with Claude Cowork" is an article Anthropic published on April 29, 2026. It announces a guide, put together to help teams get the most out of Claude Cowork, that walks through deploying the product across a business function. The guide's topics are where to start, how to structure a pilot, common use cases, and best practices for driving adoption at scale.